**Exercises: interpreting tunnel client diagnostics in Claude Enterprise**

The tunnel client of an MCP tunnel includes a `doctor` command, the first tool for a client that never connects. It checks DNS, TCP, TLS and the `local proxy`, and you fix whichever check fails.

**Exercise 1.** An Owner opens **Organization settings > Tunnels** in claude.ai and finds no **Connect tokens** section on the tunnel's page. The install predates release 3.0.0. Do the standard steps apply?

*Answer.* No. The missing section, like a **Beta** badge or **Beta token**, marks a research preview tunnel, which the steps cover only from release 3.0.0. Upgrade from research preview or contact the Anthropic account team. An Owner or a Primary Owner opens this page.

**Exercise 2.** On Helm, one pod is `Running` and not Ready, and another is `Pending`. Where does `doctor` run?

*Answer.* In the first pod:

```bash
kubectl -n mcp-tunnel exec <pod> -c tunnel-client -- \
  /tunnel-client doctor --config /etc/tunnel-client/config/tunnel-client-config.yaml
```

A pod in any status other than `Running` takes the stalled-rollout fixes.

**Exercise 3.** TLS fails at two sites. A forward proxy intercepts TLS at site A, and site B has no such proxy.

*Answer.* Site A uses the fix for `certificate signed by unknown authority`. Site B checks the firewall. Had DNS or TCP failed, either site would compare its firewall rules with the stack's outbound connections.

**Exercise 4.** Nothing fails, yet the client still isn't connected.

*Answer.* Check whether the tunnel is at capacity or the log shows `exceeds limit 100`, because `doctor` passes under both conditions.